**Surely I need one cost query per dimension and then a join? I want workspace, model, tier, context window, geo, cost type and token type, daily.**

No join is needed. The cost endpoint of the Usage and Cost Analytics API (beta) takes all seven in one request. With the Anthropic Python SDK:

```python
client = anthropic.Anthropic()

rows = client.beta.organization.analytics.cost.list(
    starting_at="2026-09-08T00:00:00Z",
    ending_at="2026-09-15T00:00:00Z",
    time_bucket_width="1d",
    group_by=[
        "workspace_id",
        "model",
        "service_tier",
        "context_window",
        "inference_geo",
        "cost_type",
        "token_type",
    ],
    limit=1000,
)

for row in rows:
    print(row.starting_at, row.group.model, row.group.token_type, row.cost.amount)
```

All seven dimensions are attributes of `row.group`, although this loop prints only two. `row.starting_at` marks the start of the day's bucket, and `row.cost.amount` is the cost. `limit=1000` sets only the page size, because the SDK fetches the remaining pages as you read. For Claude Enterprise organizations, `workspace_id` is `null`.